**A 400 error after adopting Claude API version `2026-10-21`**

Code that moves to Claude API version `2026-10-21` and begins receiving 400 errors might be sending a parameter that this version has dropped. The error is triggered by sending the parameter at all, and it occurs on all Claude models, since a version-level removal is not tied to one model. Three parameters to look for and delete from the request are `temperature`, `top_p` and `top_k`.